**We wrote our response file 20 minutes ago, yet a Safety Notice says Anthropic found none. Should we panic?**

Read the notice's `message` first. A Safety Notice is a message from Anthropic in Claude Platform's Safety Cases API (beta), and a sample `response_requested` notice covers your situation:

```json
{
  "kind": { "type": "response_requested" },
  "message": "Anthropic has found no valid response to the Case in case_ids. Review the Case and write your response file before the time in respond_by. If you wrote a valid response file in the last hour, ignore this notice.",
  "respond_by": "2026-11-30T18:42:07Z"
}
```

Under that wording, a valid file written 20 minutes ago means you can ignore the notice. The exception applies only to a valid file. Otherwise, write one before the time in `respond_by`. A notice doesn't always set a deadline, and when it has none, `respond_by` is `null`.